# How to turn on Design and Slides for Claude for Government members

Design and Slides let members of Claude for Government ask Claude, in Claude Desktop, for a slide deck or for a design such as a poster, a mockup, or a web page. The work opens next to the conversation, where the member and Claude can each edit it. The feature is in beta, starts out off, and needs Claude Desktop 6.6395.0 or later.

**Who can do this:** a tenant administrator or an organization owner.

1. In the admin portal, go to **Settings > Config**.
2. Find **Product availability > Artifact types**.
3. Expand **Design** or **Slides**.
4. Turn on its switch.
5. Click **Save changes**.
6. To offer both types, repeat steps 2 to 5 for the other setting. Each has its own switch, so enabling **Slides** leaves **Design** off.

**Limiting the audience.** A switch doesn't have to apply to everyone. To reach some members only, turn the feature on for one group.

**When the change takes effect.** Members get it when they restart Claude Desktop, so include the restart in your announcement.

**What to tell members.** When Claude asks to create a design or deck, or to save a change to one, the member clicks **Create** or **Update**. A short announcement could read:

> Slides (beta) is now on. Restart Claude Desktop to get it. When Claude asks to create a deck or to save a change to it, click **Create** or **Update**.